**I'm porting an agent to Claude's batch API. It uses the `wait_20261101` tool and sets `server_timeout_minutes`. What has to go?**

Remove both, and check your tool results too. Async tools aren't available in Message Batches API requests, so the `wait_20261101` tool returns a validation error, and so does a `status` field on a `tool_result` block. The beta `server_timeout_minutes` parameter, which sets the server timeout, fails validation for a different reason: a batch request uses the default server timeout. Tool use in general is still allowed in a batch, including all server tools such as web search, web fetch and code execution. It's the async tool pieces and the custom timeout that a batch request can't carry.